**The n8n plugin for Claude and its workflow tools**

The Claude marketplace lists a plugin for n8n at claude.com/marketplace/plugins/n8n, under the short description "Access and run your n8n workflows". According to the listing, users can talk to their n8n instance directly from Claude in order to create and test automations, and to search and manage resources like workflows, data tables and projects. The plugin does this through named tools, and eleven of them fall into three groups that concern workflows and their executions.

The first group finds, inspects and runs workflows. Finding is the job of `search_workflows`, inspection belongs to `get_workflow_details`, and `execute_workflow` runs a workflow. An execution is a run of a workflow, and two tools in this group deal with executions: `get_execution` and `search_executions`. Workflows and executions therefore each have a search tool and a tool whose name begins with `get_`.

A second group creates, validates and tests workflows. It has four members. Creation is handled by `create_workflow_from_code` and validation by `validate_workflow`, while testing is covered by two tools, `prepare_test_pin_data` and `test_workflow`. These four correspond to the listing's statement that users can create and test automations from Claude.

Publication forms the third and smallest group, which is a pair of opposites. The tool `publish_workflow` publishes an n8n workflow, and `unpublish_workflow` unpublishes one.

Running, testing and publishing are thus separate tools in the n8n plugin: `execute_workflow`, `test_workflow` and `publish_workflow` each have their own entry in the tool list.